**I've built RAG systems before, but how do I code the loop for contextual retrieval when the whole document won't fit in Claude's prompt?**

Build a smaller context for each chunk. This Python pattern, from the Claude Academy course on Claude with Google Cloud's Vertex AI, takes the first two chunks plus up to two chunks right before the current one and joins them with newlines. It passes that text to `add_context`, the course function that asks Claude for a situating snippet and returns it followed by the chunk. The result is stored in `retriever`, the course's retriever object.

```python
num_start_chunks = 2
num_prev_chunks = 2

for i, chunk in enumerate(chunks):
    context_parts = []

    context_parts.extend(chunks[: min(num_start_chunks, len(chunks))])

    start_idx = max(0, i - num_prev_chunks)
    context_parts.extend(chunks[start_idx:i])

    context = "\n".join(context_parts)

    contextualized_chunk = add_context(chunk, context)
    retriever.add_document({"content": contextualized_chunk})
```